A Model Context Protocol (MCP) server on a stdio transport can write its logs to stderr, and one that needs structured observability can use OpenTelemetry. Both mechanisms are established, broadly used and a better fit for logs than a channel inside the application protocol. SEP-2577, created on 2026-04-14, presents them as the alternatives to MCP Logging (`logging/setLevel` and `notifications/message`), which it deprecates.